An agency that builds a language-coaching chat for several clients keeps saved lessons in one shared database. When a learner returns, a worker resumes the lesson through whichever account is idle, and a router sometimes moves a lesson to another model with only the last few turns attached.

Both habits need attention for Claude Haiku 5.5 on the Messages API.

A stored conversation should be replayed through the account that produced it, including its thinking blocks, which carry the model's reasoning. The agency therefore records the originating account with each lesson and resumes it there.

When a router or fallback moves a conversation between models, the application should keep sending the whole history rather than a trimmed version. Even then, some model switches drop the conversation's reasoning, so the team checks each switch that its router can make.